**Session idled with `retries_exhausted`, then woke up without me sending anything**

*Is that a glitch? Claude Managed Agents (beta), and a dynamic workflow run had just ended.*

It's expected, and it's the signal to watch for. An idle with `retries_exhausted` means the agent gave up on an error. It can come before or after the agent read the run's ending notice (what the server sends the agent once a run ends), and the idle doesn't say which.

A session that goes back to `running` on its own shows the agent taking its turn on a notice, so wait for the next idle and judge that one. Never record the `retries_exhausted` idle as done. Had the session stayed idle, you would treat it as a failed agent turn instead.